An Anthropic federation rule that never passes may be looking for a claim that the token simply lacks. In Claude API Workload Identity Federation, a match on a missing claim cannot succeed, whatever value the rule expects. With Microsoft Entra ID, token versions are one cause of this claim name mismatch. If the decoded token shows `ver` as `1.0`, its client ID is not under `azp`: v1.0 tokens place it in `appid`.